A developer at a small company that makes inventory software has seen other products appear inside Claude, where people view the tool and ask Claude to change what is open. He wants to know what technology sits underneath, and how much of it developers can work with.

Those experiences are Claude's interactive connectors, and they run on an extension called MCP Apps. In the changelog entry announcing that interactive connectors can open the whole tool in Claude, Anthropic also announced that support for more of the MCP Apps extension was in public preview for developers. The entry named two parts of that added support: app tools and embedded sites.

For his planning, MCP Apps is the extension to study, and he should treat support for app tools and embedded sites as a public preview at the time of that announcement.